# How to set up a third-party Claude Desktop deployment on Linux

Claude Desktop reached Linux in v1.17377.1 (2026-06-30). That release also gave administrators of third-party (3P) deployments a way to manage Linux machines. These steps follow what the late June and early July 2026 releases introduced.

**1. Check the platform.** The Linux app was released for Debian and Ubuntu, on x64 and arm64 processors. It was installable as a .deb package.

**2. Provision managed configuration.** Managed configuration is the set of settings that an administrator supplies for the app. On Linux, v1.17377.1 let administrators place those settings in a root-owned file at this path:

```
/etc/claude-desktop/managed-settings.json
```

The app validated the file against the same schema as the macOS and Windows sources of managed settings.

**3. Supply plugin marketplaces.** A plugin marketplace here is a git repository that the app shows in its plugin Directory. The `allowedPluginMarketplaces` key, added for 3P deployments in v1.17377.1, names those repositories. Configured repositories appeared under the Directory's Organization tab. The same release made admin-configured marketplaces refresh automatically when their source repository updated.

**4. Don't count on a default marketplace.** Claude Desktop v1.18286.0 (2026-07-02) stopped adding Anthropic's default plugin marketplace automatically on 3P deployments. Administrators were directed to provision marketplaces through `allowedPluginMarketplaces`, which was labeled beta at that release.

**5. Leave out the retired key.** The `disableDefaultPlugins` key was removed in v1.18286.0. It had no effect on 3P deployments, so a new Linux settings file has no reason to include it.